**`enableFileCheckpointing` / `enable_file_checkpointing` with a session store**

File checkpointing in the Claude Agent SDK is turned on by `enableFileCheckpointing` in TypeScript and `enable_file_checkpointing` in Python. It writes its file backups straight to local disk, and the SDK doesn't mirror those backups to a `SessionStore`, the adapter that copies session transcripts to external storage. Because of this conflict, the SDK throws at startup if you combine file checkpointing with a store.